Someone may ask for a TestDino audit of code that is not Playwright code. The TestDino audit flow does not cover such a target, so Claude is instructed to say that the flow is for Playwright automated tests and to offer an ordinary review in its place. That handling is specified by the `testdino-audit` skill, part of the TestDino plugin in the anthropics/claude-plugins-community repository on GitHub.